**`/etc/claude/gateway.yaml` for Claude apps gateway on ECS**

`/etc/claude/gateway.yaml` is the path inside the container image where the configuration goes when Claude apps gateway runs on Amazon ECS. In Anthropic's AWS example (working, but not a supported production deployment), the bundle's Dockerfile copies the filled-in `gateway.yaml` there during the image build, and a Dockerfile you write yourself must copy it to the same path. The three secrets are not part of that file: the ECS task definition injects them as environment variables.